**What `budget_tokens` value do people recommend for Claude Haiku 5.5?**

The question carries over a habit from earlier models. Setting `budget_tokens` by hand is extended thinking, the manual mode of earlier Claude models. Claude Haiku 5.5 uses adaptive thinking instead, in which the model itself decides how much to think about a request.

Your control on Claude Haiku 5.5 is the effort parameter, which steers the depth that the model chooses rather than fixing a token budget. On the Claude API, effort defaults to `medium` for this model, so a request that leaves it unset runs at that level. Adjust effort when you want Claude Haiku 5.5 to think more or less deeply.